Nothing is saved without explicit approval, and a Brand Voice plugin user is meant to hear this at the very start of brand discovery. A short orientation of 2-3 sentences comes first and previews the search of connected platforms, the discovery report, and the optional step of generating guidelines and saving them in the working folder as `.claude/brand-voice-guidelines.md`. Giving this preview ahead of any other action is an instruction to Claude in the `/brand-voice:discover-brand` command for Claude Cowork.